**`constraints/storage.retentionPolicySeconds` and four other constraints for EFS**

`constraints/storage.retentionPolicySeconds` must not apply to the Google Cloud project that holds your bucket for Enterprise Frontier Safeguards (EFS, beta) customer-owned storage. Four more organization policy constraints can apply, provided each one allows a specific value:

| Constraint | Must allow |
| --- | --- |
| `constraints/gcp.restrictCmekCryptoKeyProjects` | This project |
| `constraints/storage.softDeletePolicySeconds` | 0 |
| `constraints/gcp.resourceLocations` | The bucket's region |
| `constraints/cloudkms.allowedProtectionLevels` | `HSM` |

Review all five while checking your organization's policies, before creating the bucket.